**The `findings` key in Claude Approvals**

`findings` is a rule key in `.claude/approvals.yml` that says who may close a finding. Findings are review threads that a classifier reports, and a condition can read the severity of the open ones as `.severity`. A finding is closed by resolving its thread or with `@claude approvals resolve`. Resolving lowers `.severity` only if a rule's `findings` key lists who may close findings.

**Warning:** anyone listed can lower `.severity` and pass a failed review by closing findings without fixing anything. Keep these lists short.